**`configs` in an `agent_toolset_20260401` entry (Managed Agents, beta)**

`configs` is an array inside the `agent_toolset_20260401` entry of a Managed Agents agent's `tools` list, as returned by the Claude API's Create Agent endpoint (`POST /v1/agents`). Each element configures one tool of the toolset. The array can hold configuration objects for `bash`, `edit`, `read`, `write`, `glob`, `grep`, `web_fetch` and `web_search`. The endpoint is in beta, so requests must send `managed-agents-2026-04-01` in the `anthropic-beta` header. A request includes the toolset like this:

```json
"tools": [
  { "type": "agent_toolset_20260401" }
]
```